Webhooks prefixed `deployment_run.` report on single runs of a scheduled deployment in Claude Managed Agents. There are three of them. Anthropic POSTs `deployment_run.started` to a subscribed HTTPS endpoint as the run begins. The outcome arrives as `deployment_run.succeeded` when the run created its session, or as `deployment_run.failed` when it created none. All three are tied to the schedule: when someone triggers a run manually, Managed Agents emits no `deployment_run.*` event for it.